Whether you kept the failed install decides how setup resumes on a full MCP tunnel in Claude Enterprise. A kept install needs only another setup run, while a removed one has to be added again as a cluster or host. Before either, an Owner helps you revoke an unused certificate. Choose carefully, since revoking a certificate authority (CA) that an install relies on breaks its requests immediately. A tool call through the tunnel then confirms success. This sequence resolves the log message `maximum of 2 non-archived certificates`.